An admin at a retail demand-forecasting vendor has the agreement open in a browser tab and a finger on the accept button. The vendor reaches Claude through a cloud platform, and the plan is to accept now and treat clients' requests as unretained from tomorrow morning.

Two parts of that plan are out of order. On any cloud platform, a company that wants to offer zero data retention (ZDR) to its end customers contacts its Anthropic account team before accepting the terms, because the team might need to set up access. After accepting, the company shouldn't assume that ZDR is on there until the account team confirms it. The admin therefore leaves the tab alone, writes to the account team, accepts afterward, and regards ZDR as active on that cloud platform only once the confirmation has arrived.